**List Events and Stream Events (Anthropic beta API)**

List Events and Stream Events both return a session's events in Anthropic's beta API: the first lists them and the second streams them. With either endpoint, the result of a built-in tool call can be a `user.tool_result` event or an `agent.tool_result` event, so a client should handle both types.

```
GET /anthropic/v1/sessions/{session_id}/events         List Events
GET /anthropic/v1/sessions/{session_id}/events/stream  Stream Events
```